Breach notification under GDPR (the General Data Protection Regulation) has two parts in the summary given by the `compliance-check` skill of Anthropic's Legal Productivity Plugin. The supervisory authority must be notified within 72 hours of the organization becoming aware of a personal data breach. Affected individuals must be told without undue delay if the risk is high. The skill lists this among the key obligations for in-house legal teams.